Coming back to find delegated work stalled on a trivial approval defeats the purpose of stepping away. To avoid it, a person can state a single time which steps the agent may carry out without them, beginning with easily reversed ones and widening the permissions as they review the results. In Claude Duet this instruction is called a standing rule. It doesn't remove check-ins altogether, because Claude Duet's design still has it check in ahead of high-risk actions.